**A permission tool that Claude Code can't see**

Suppose a Claude Code run reaches its first permission decision, and the MCP tool chosen with `--permission-prompt-tool` is absent. Perhaps the server failed to connect, or perhaps the servers that did connect offer nothing under that name. Either situation produces an error of this form, with your own tool's name in place of the example:

```text
Error: MCP tool mcp__permissions__approve (passed via --permission-prompt-tool) not found. Available MCP tools: none
```

To learn which MCP tools were actually connected, read the end of the message: they are named after `Available MCP tools:`, which shows `none` in this example.